**How to retire "think step by step" from a Claude prompt**

Many older prompts end with an instruction to reason step by step. On a model that uses Claude's thinking feature, where Claude works through a problem before replying, follow this order instead.

1. **Remove the instruction and test.** Thinking already performs the stepwise work, so the starting point is a prompt without that line.

2. **Test on problems that depend on steps.** Math, coding, analysis and agent work are where thinking pays off most. A lookup or a short label is a poor test, because such requests gain little and Claude spends little thought on them.

3. **Expect some turns without thinking.** Under adaptive thinking, Claude settles for each request whether to think. A single conversation may therefore mix turns that have thinking with turns that have none.

4. **Raise effort if the answers lack depth.** Effort is the control for how many tokens Claude spends on the entire response. How often and how deeply Claude thinks is part of that spending, which is why effort is the first lever. Claude Fable 5.2, for example, thinks before almost every reply once effort is `high` or above.

5. **Steer from the prompt last.** Add guidance about thinking to the prompt only when higher effort has not fixed shallow answers.

Keep the two terms apart while you tune. Thinking names the work done before the answer, and effort names the token spending across the whole response, thinking included.